**Seeing which custom skills a workspace has**

To review the custom skills uploaded for Claude, you want each one's name, ID, current version and creation time, plus the last update time if one exists. Those values appear as `display_name`, `skill_id`, `latest_version_id`, `created_at` and the optional `updated_at` in the Claude Cookbook notebook "Building custom Skills for Claude", published October 15, 2025. An empty result leads to a message that no custom skills were found. The overview comes from `list_custom_skills`, a Python helper that belongs to the notebook rather than to the Anthropic SDK.

```python
my_skills = list_custom_skills(client)  # client: Anthropic client
if my_skills:
    for i, skill in enumerate(my_skills, 1):
        print(f"{i}. {skill['display_name']}: {skill['latest_version_id']}")
else:
    print("No custom skills found in your workspace.")
```